# Rewriting repository URLs on Claude Code self-hosted runners

A self-hosted environment, in public beta on Team and Enterprise plans, runs Claude Code cloud sessions on runners that you deploy inside your network. Each runner receives repository URLs from the control plane as HTTPS addresses that carry your git host's hostname. For GitHub Enterprise, that hostname is the one you configured for the GitHub Enterprise integration on claude.ai. Two repeatable runner flags change the address before the clone starts.

`--git-host-rewrite <from>=<to>` swaps one hostname for another. It exists for split-horizon DNS, where Anthropic reaches your git host under an external name and runners have to use an internal one.

`--git-ssh-rewrite <host>` changes the protocol. It suits a git host that accepts nothing but SSH, or a runner host whose only credential is an SSH key. With `--git-ssh-rewrite github.com`, the runner turns `https://github.com/owner/repo` into `git@github.com:owner/repo`. The SSH connection must succeed without a prompt.

The runner applies host rewriting first, so a runner that uses both flags names the internal hostname in `--git-ssh-rewrite`. When you want full control over checkout, a `checkout` lifecycle hook is the tool to use.

Bitbucket Cloud needs its own setup for SSH clones. Update the runner to v2.1.335 or later, then pass `--git-ssh-rewrite ssh.bitbucket.org` and drop any `--git-ssh-rewrite bitbucket.org`. Open egress to `ssh.bitbucket.org` on port 22 and put its host key in the runner's `known_hosts` file. If the runner's SSH config has a `Host bitbucket.org` block, copy everything in it except `HostName bitbucket.org` into a `Host ssh.bitbucket.org` block. A runner that already lists `ssh.bitbucket.org` or `altssh.bitbucket.org` in the flag, without `bitbucket.org`, needs only the update and keeps its flag unchanged.